When Claude reports a weak spot in a small business's growth, it is asked to give the specific problem, the number that shows it and the likely cause. When it reports a strength, it is asked to be specific and give the number, and a cause is not part of the requirement. These two standards apply to the "What isn't" and "What's working" lists respectively, as set by the growth-pulse skill's output template in Anthropic's Small Business plugin.